In the Anthropic Ruby SDK, the library for calling the Claude API from Ruby 3.2.0 or higher, `Anthropic::Internal::Type::BaseModel` sits above every parameter object and every response object. Anything that inherits from it gains conversion helpers such as `#to_h`, `#deep_to_h`, `#to_json` and `#to_yaml`. Pretty-printing also comes from this parent, and it covers the classes themselves as well as their instances.

```ruby
anthropic = Anthropic::Client.new
message = anthropic.messages.create(
  max_tokens: 1024,
  messages: [{role: "user", content: "Hello, Claude"}],
  model: Anthropic::Model::CLAUDE_OPUS_5_6
)

puts(message.to_json)
```